An infrastructure engineer, Viktor, is writing the alert rules for a pipeline that publishes internal add-ons to claude.ai. His draft lumps every 400 and 403 into one bucket labeled "bad request or bad key", which leaves the on-call person with nothing to search for.

The Create Plugin endpoint (`POST /v1/organizations/plugins`), part of the Plugins API for Claude Enterprise organizations, names these failures in `error.details.error_code` of the response body. With HTTP 400 the code can be `cmek_key_disabled`, `cmek_key_network_blocked` or `unsupported_charset`. With HTTP 403 it can be `sandbox_egress_restricted`. Viktor gives each of the four codes its own rule and puts the exact string in the alert title. Because the endpoint can also return the general HTTP errors of the Claude API, he keeps one catch-all rule for responses that carry none of these codes.